An empty initializer is not enough for tool search in the Anthropic C# SDK. The tool object needs its `Type` filled in by the developer before it is wrapped in a `ToolUnion`. Tool search is a non-beta Claude API feature, so the surrounding request uses the `Anthropic.Models.Messages` types rather than their beta equivalents. Written on one line, the declaration is:

```csharp
new ToolUnion(new ToolSearchToolRegex20251119 { Type = ToolSearchToolRegex20251119Type.ToolSearchToolRegex20251119 })
```